**Q: I blocked a Slack tool for one of our custom roles, but it still looks switched on in a teammate's iPhone settings. I assume role permissions just don't work on mobile?**

They do work. Custom-role connector permissions on Claude Enterprise plans are enforced in Claude Mobile on both iOS and Android. A blocked tool is stripped from Claude's view, and any call to it is rejected. What your teammate sees is a display gap: a blocked tool may still look active in mobile connector settings until interface updates ship, but it can't be used. Do confirm that the teammate's role is set to "Custom," since connector permissions on custom roles don't apply to members with the User, Admin, or Owner roles.